**Test the tunnel, then revoke the old CA (supplied MCP tunnel server certificate)**

"Test the tunnel" and "Revoke the old CA" are the last two steps in replacing the certificate authority (CA) of a server certificate you supplied to a Claude Enterprise MCP tunnel. The test is a tool call, made when each install serves the new certificate. Revocation depends on its result: once the test passes, ask an Owner to revoke the CA with the old fingerprint under **Certificates** on the tunnel's page in claude.ai.